The `retry-after` response header controls how long a Claude API SDK pauses before repeating a failed request: the SDK waits for the time that the header gives. If the header is missing, the SDK uses exponential backoff, with delays from 0.5 to 8 seconds. Code that calls the Claude API without an SDK should follow `retry-after` and also `x-should-retry` (the header that says whether to retry), and should add its own backoff and retry limit.